Every afternoon, Marcus, a support lead, highlights long Slack threads, pastes them into his Claude chat window, types a paragraph explaining who everyone is, and then carries the reply back to Slack. When a colleague adds a new message, he repeats the trip.

This routine is what Claude Tag removes. With Claude Tag, available for Team and Enterprise accounts, Claude is added to a channel in a team workspace like Slack and is already there following along. Marcus no longer has to switch back and forth between the workspace and a separate Claude chat window, and he no longer has to copy and paste messages to give Claude the context it needs. He adds Claude to the support channel and asks his question in that channel, where the discussion is already taking place.